**We sell on several marketplaces. Can Claude follow our Bling orders across them?**

With Bling MCP it can, according to the plugin's Claude marketplace listing. Bling MCP is the Model Context Protocol connector that links a Bling ERP account to Claude, and its "Sales & Orders" capability covers three jobs: querying open sales orders, tracking order statuses and monitoring fulfillment across multiple marketplaces. Two of the plugin's listed tools name sales orders directly, `createSalesOrder` and `getSalesOrder`. You make the request in natural language, for example by asking Claude which sales orders are still open.